`AsyncAnthropic` is constructed two ways in the Python scripts that wrap a Model Context Protocol (MCP) server as Claude Managed Agents (beta) custom tools. Called with no arguments, it authenticates with your Claude API key from `ANTHROPIC_API_KEY`; this form belongs in the script that declares tools, run where you create agents and not on the worker host. Given `auth_token`, it uses the environment key, which is the form for the self-hosted worker.

```python
# Declaration script (Claude API key)
AsyncAnthropic()

# Worker (environment key)
environment_key = os.environ["ANTHROPIC_ENVIRONMENT_KEY"]
AsyncAnthropic(auth_token=environment_key)
```